Two teams at a travel agency are starting projects that call the same Model Context Protocol (MCP) server with no human signing in. Lucia's booking sync is written in TypeScript, and Omar's price report is written in Python. Each wants to know which package to add first.

Both need an official MCP SDK, which has built-in support for client credentials authentication: the OAuth Client Credentials extension's flow, where an application authenticates with a client secret or a signed JWT. Lucia installs the TypeScript SDK from npm:

```bash
npm install @modelcontextprotocol/client
```

Omar installs the Python SDK with pip:

```bash
pip install mcp
```

After installing, each creates a provider matching their credential format and connects. Lucia imports her provider from `@modelcontextprotocol/client`, while Omar imports his from `mcp.client.auth.extensions.client_credentials`. Either SDK then obtains and refreshes tokens automatically.